Standalone Claude Console organizations on the Claude API complete Compliance API setup in two steps:

1. An organization admin visits `platform.claude.com/data-controls/compliance` and turns on the **Compliance API** toggle. The change takes effect immediately.
2. The admin creates a new Admin API key.

That Admin API key reaches the Activity Feed of the Compliance API.